**Decision guide: which module of "Building with the Claude API" fits your need?**

Four common needs map to four modules of the Claude Academy course "Building with the Claude API".

**You want to write better prompts.** Open "Prompt engineering techniques". After an introductory "Prompt engineering" lesson, it teaches being clear and direct, being specific, structuring with XML tags and providing examples.

**You want to build retrieval and search.** Choose "RAG and Agentic Search". It introduces Retrieval Augmented Generation (RAG), then covers text chunking strategies, text embeddings, the full RAG flow and how to implement that flow. BM25 lexical search and a multi-index RAG pipeline are its last two lessons.

**You need a particular Claude capability.** "Features of Claude" gathers extended thinking, image support, PDF support and citations. Prompt caching gets three lessons there: "Prompt caching", "Rules of prompt caching" and "Prompt caching in action". Code execution and the Files API share one lesson.

**You are building with the Model Context Protocol (MCP).** The "Model Context Protocol" module covers MCP clients, defining tools with MCP, the server inspector and implementing a client. It continues with defining resources, accessing resources, defining prompts and using prompts in the client.

The word "prompts" turns up in both the first and the last of these. A developer who wants to improve the wording of instructions belongs in "Prompt engineering techniques", while "Defining prompts" and "Prompts in the client" are MCP lessons.